**Q: Searched the whole `Anthropic\Bedrock` namespace for something that handles Claude Platform on AWS and came up empty. Does PHP not support it?**

It is supported, under a different namespace. The Anthropic PHP SDK treats Claude Platform on AWS as its own integration, apart from Amazon Bedrock, and the class is `Anthropic\Aws\Client`. The `Anthropic\Bedrock` classes cover `bedrock-mantle` and `bedrock-runtime`. Two conditions apply to the AWS client: it is available in beta, and it requires `aws/aws-sdk-php` as a soft dependency, so that package has to be installed in your project.

```php
$client = new Anthropic\Aws\Client(workspaceId: $workspaceId);
```

Setting `ANTHROPIC_AWS_WORKSPACE_ID` is the alternative to passing the workspace ID in code.